The `settings` object in the Zoom plugin's scheduled-meeting example holds eight options of three JSON kinds. Five are booleans: `host_video`, `participant_video`, `join_before_host`, `waiting_room` and `mute_upon_entry`. One, `approval_type`, is a number. The remaining two are strings: `auto_recording` carries `"cloud"`, and `alternative_hosts` carries an email address.

```json
"settings": {
  "host_video": true,
  "participant_video": false,
  "join_before_host": false,
  "waiting_room": true,
  "mute_upon_entry": true,
  "approval_type": 2,
  "auto_recording": "cloud",
  "alternative_hosts": "alt.host@example.com"
}
```